When one error pattern shows up again and again in the build output of a migration, patching each instance by hand is the wrong response under the Claude Code Migration Kit. The repetition is read as an indictment of the rulebook. Claude is instructed to put an amendment to the rulebook in a queue for the human and to suggest that the slice affected by that rule be regenerated. This instruction comes from Anthropic's Step 4 survey build prompt, `prompts/05-survey-build.md`.